"We're on Microsoft Foundry" is all that a developer knows about the deployment target for a museum cataloguing assistant. Curators should see a note before each collection lookup, and the preferred model is Claude Fable 5.1.

The hosting variant has to be confirmed first. These notes are progress updates, which Claude writes between tool calls, and their beta on the Messages API covers different models on the two variants. Microsoft Foundry (hosted on Azure) supports just Claude Opus 5.5, Claude Sonnet 5.6 and Claude Sonnet 5.5. Microsoft Foundry (hosted on Anthropic) supports those three plus Claude Fable 5.2, Claude Mythos 5.2, Claude Fable 5.1, Claude Mythos 5.1, Claude Fable 5 and Claude Opus 5.6. On the Azure-hosted variant, the assistant needs one of the three models listed for it.

Either way, requests set `thinking.display` to `"updates"` and send the beta `thinking-display-updates-2026-08-18`.